Two days before a product launch, a marketing analyst has asked for more room in her Claude spending allowance. Her ask is still waiting for an answer. The engineering manager who oversees the account agrees with it and wants to grant it from a script.

The Claude API has an approve endpoint for spend limit increase requests, which are requests to raise a configured cap on metered spend. It approves a request that is pending. The manager sends a `POST` with the request's ID in the path, followed by `/approve`:

```
POST /v1/organizations/spend_limit_increase_requests/{spend_limit_increase_request_id}/approve
```

An approve call made through the API is recorded with the resolution `decision`, not `auto_approval`, which is reserved for requests approved automatically under the organization's auto-approval setting.